Could reading the tamper-evident log show you an access sooner than Anthropic is ready to serve it? It cannot, because an Access Transparency event is held out of the transparency log (beta) until it becomes eligible for the Compliance API Activity Feed, where events appear within 2 business days of the access. At that point the log is written first and the feed follows. A comparison made between those two steps finds a log entry with no feed event yet, and this short lag should not be treated as a discrepancy.